`option.WithDebugLog` belongs to the `option` package of the Anthropic Go SDK and is meant for debugging, where calling it with `nil` might help. It returns a `RequestOption`, the closure type that adjusts a request's configuration, so it can be supplied to `anthropic.NewClient()` to cover the client's Claude API requests or added to a single call.

```go
client := anthropic.NewClient(
	option.WithDebugLog(nil),
)
```